**Connection dropped in the middle of a respond call**

*My request to answer a Safety Case timed out and I can't tell if it landed. Resend?*

Yes, provided you resend the very same response. In the Safety Cases API (beta), sending an identical response again returns 200 and changes nothing, so retrying is safe. What fails is a changed answer. If the first request did arrive, it closed the Safety Case, and any other valid response then gets a 400 error with `error.details.error_code` set to `case_closed`. Store the `determination`, `policy_categories`, and any `verdicts` before the first attempt, and have the retry reuse them instead of rebuilding them from data that a reviewer might have edited since.